`auto` is not a human checkpoint in Claude Managed Agents. Under this permission policy the server evaluates each tool call, and a call that it determines to be safe runs before any person sees it. The effects of that call may not be reversible. Use `always_ask`, which pauses a call for your approval, on any tool whose calls a person must review first. This `configs` entry does that for `bash`:

```json
{ "name": "bash", "permission_policy": { "type": "always_ask" } }
```